A subtitle agency uses Claude Opus 5.5 to translate full episode scripts. The first line of each translation shows up promptly, but finishing a forty-minute episode takes long enough that editors wander off and lose their place.

Fast mode suits this kind of slowness. It raises output tokens per second (OTPS), the rate at which Claude writes its answer, by up to 2.5x compared with standard speed, and a long script is mostly output. The agency opts in by adding `speed: "fast"` to its Messages API request on the Claude API.

Two caveats belong in the decision. Fast mode is billed at premium pricing. It also targets OTPS only: time to first token (TTFT), the wait before the first piece of output arrives, is not where its benefit lies. If the editors' complaint had been a slow start, fast mode would not be the fix.